A developer is building a website maintenance agent that must keep notes, run shell commands, edit files, and click through pages. She hopes Anthropic offers ready-made definitions and wonders who would run them.

The Claude API has Anthropic-schema tools, whose schemas Anthropic publishes for common operations:

- `memory` manages scratchpad memory.
- `bash` runs shell commands.
- `text_editor` edits files.
- `computer` controls a desktop.
- `browser` controls a browser.

All five are client-executed, so her application does the running. The execution model is identical to that of tools she would define herself: the response contains a `tool_use` block, her code performs the operation, and she sends back a `tool_result`. When Claude requests a command through `bash`, for example, her code runs it and returns the output.